The Legal plugin for Claude is a pre-built Anthropic plugin that you customize by connecting your document store, sharing your standard positions, and supplying references. Standard positions are given by clause type: what's acceptable, what's negotiated, and what's escalated. The references are past redlines and your fallback clause library. Once customized, `/review-contract` flags deviations against your positions using your severity labels, and `/triage-nda` screens against your defaults for term, jurisdiction, and carveouts.